**`subagents` and `workflows` for an advisor-only agent**

In the `multiagent_20261001` block of Claude Managed Agents (beta), `subagents` governs delegation and `workflows` governs background runs of many agents. Both should be `{"type": "disabled"}` when you migrate a `coordinator` agent whose only entry was an advisor, since such an agent does its own work. The Python block, with `advisor_model` holding the advisor's model, is:

```python
multiagent = {
    "type": "multiagent_20261001",
    "advisor": {"type": "enabled", "model": advisor_model},
    "subagents": {"type": "disabled"},
    "workflows": {"type": "disabled"},
}
```